A long session may reach one hard step that deserves more tokens than the turns before it, and raising effort there need not cost the prompt cache. Claude Opus 5.5 and Claude Fable 5.1 allow the mid-conversation switch. So do Claude Opus 5, Claude Haiku 5.5 and Claude Sonnet 5.6, provided the platform is one that supports it. Thinking must not be disabled on Claude Opus 5 or Claude Haiku 5.5, or the change fails with a 400 error. The mechanism is a per-message `output_config` that carries the new effort level.